# Help desk questions: network folders in Claude Desktop on 3P on Windows

These answers cover Claude Desktop on third-party (3P) on Windows, where users attach workspace folders for the agent to work in.

**Can the agent attach a network drive by itself?**
No. Attaching a network-drive path is reserved for the user, and that rule is a security boundary. The user either picks the folder in the folder picker or clicks **Allow** if Claude Desktop asks whether the agent may access it.

**Can we prevent users from attaching network folders altogether?**
Yes. An administrator lists only local folders in `allowedWorkspaceFolders`, the managed configuration setting that limits which paths can be attached. Users may then attach only folders inside those local roots.

**A user's network folder is kept available through Windows Offline Files. Where should tasks run?**
In a folder on the computer's `C:` drive, with the user copying results to the network folder afterwards. In an Offline Files folder, such as a redirected Documents folder, a shell command run to rename or save a file can delete it from the computer and the file server, even without approval to delete.

**A file vanished from such a folder during a task. What should the user try?**
The place to search is the folder that held the file. The user looks for a newly created file whose name is unfamiliar. If File Explorer shows none, turning on **Hidden items** under **View** may reveal it. That file can contain the most recent contents of the missing one, and the user can copy it to the original name.